# Rollout plan: trying a new identity provider on a live domain

A Claude parent organization that is replacing its identity provider (its SSO application) can test the new one on the real domain before users see it. The method relies on split domains, in which one verified domain signs in through more than one identity provider. Split domains are in beta for parent organizations enrolled in centralized management, on Enterprise plans and Claude Platform.

**Phase 1: prepare.** Add the new identity provider on the **Identity providers** tab under a recognizable name, such as "Okta (US)", and connect its SSO and directory sync.

**Phase 2: hide it first.** On its page, under **Single sign-on**, choose who can sign in with it and select "Hidden at sign-in". The order matters: these choices belong before the identity provider is added to a domain, so they already apply when users at that domain can first use it. "Hidden at sign-in" takes the identity provider off every sign-in page as soon as it is selected.

**Phase 3: attach and test.** Add it to the domain alongside the current identity provider. Testers start from its tile in the identity provider's app dashboard, provided that the identity provider shows one. Claude then asks them to confirm their email address.

**Phase 4: cut over.** Show the new identity provider on the sign-in page, then remove the old one.

**Lockout risk.** On a domain that requires SSO, a person who is offered no identity provider can't fall back to email or Google sign-in. Avoid any moment when every identity provider on that domain is hidden, unless everyone signs in from the app dashboard. If someone is shut out by a directory restriction, add them to the SCIM directory or set the identity provider back to "Everyone at its domains".